An uncertain privilege call and an impossible one get different labels in a case timeline. If the dominant-purpose question is close, litigation contemplation is borderline, or the content is mixed, the entry defaults to `priv: flag`, the same label given to communications with counsel, work-product memos, privileged drafts and joint-defense material. If no call can be made at all, because the document is unreadable or has no sender/recipient metadata, the label is `priv: review`. The distinction belongs to the `/chronology` skill in Anthropic's litigation-legal plugin (anthropics/claude-for-legal) and applies under the B-mixed posture for mixed or unscreened documents.